Following the state of a subsession in the Zoom Video SDK for Web means reading the `status` field, a `SubsessionStatus` value, from the payload of `subsession-state-change`. Receiving a broadcast is a separate job: the text arrives in a string field named `message`, and the event carrying it, according to the events reference in the partner-built Zoom plugin for Claude, is `subsession-broadcast-message`.

```javascript
client.on('subsession-state-change', (payload) => { /* handle */ });
client.on('subsession-broadcast-message', (payload) => { /* handle */ });
```